**Q: Can every history edit be rewritten as an append, so that preserved thinking on the Claude API never breaks?**

Not every one. On models with preserved thinking, such as Claude Fable 5.2 or Claude Haiku 5.5, each `thinking` block's `signature` must match the `system` prompt, `tools` and earlier messages you send back. These shapes have no natural append-only form:

- Keep-tail or background compaction, unless you use the `compact-2026-09-04` beta (on-demand compaction).
- A changed tool definition under the same name, or a connector that re-lists its tools, unless you use the `inline-tools-2026-09-15` beta.

For tools, a rename-and-withdraw form exists without the beta, but it is rarely worth the effort. Check that each beta is available for your model and platform before planning around it.